A labeled set is a group of eval cases whose expected answers a person has written down. Claude Academy's Introduction to Evals course says to write each expected answer yourself, working from the input itself, and to finish before any model runs. The code grader, meaning the code that checks answers automatically, then compares the models' answers against those expected answers.